**Q: Which containers make up a Claude Platform MCP tunnel with programmatic access? Is the provisioning tool a separate image I need to pull?**

The Compose file for programmatic access (Workload Identity Federation) has three services: `setup`, `cloudflared` and `mcp-proxy`. No extra image is involved, since `setup` reuses the proxy's image with the `/setup` entrypoint. The relevant part looks like this:

```yaml
setup:
  image: us-docker.pkg.dev/anthropic-public-registry/images/mcp-proxy@sha256:d243d30642d39857a0579e465cb3b9bf3ae7c1141e83143bb6856777a31467a5
  entrypoint: ["/setup"]
  command:
    - init
    - --api-url=https://api.anthropic.com
    - --output=dir:/data
    - --token-version=1
  profiles: ["setup"]
```

You invoke that service yourself to provision the tunnel:

```bash
docker compose run --rm setup
```

MCP tunnels on Claude Platform are in research preview, with access by request.